# How approval works for the Google Drive connector in Claude

Claude treats reading and changing differently when it uses the Google Drive connector. Searching and reading your files happen without a prompt by default once the connector is connected. Whether Claude asks before a change, such as creating a file or sharing one it created, depends on settings that you should check before requesting the change. Two of them govern ordinary conversations, and scheduled tasks have an approval mode of their own.

**Tool permissions** belong to the connector. Open your connectors at claude.ai/customize/connectors/yours, select **Google Drive**, and find **Tool permissions**. Every tool that makes changes begins at **Needs approval**. **Always allow** lets Claude use a tool without asking, and that lasts until you select **Needs approval** again. **Blocked** turns the tool off.

**Permission mode** is a message box setting that not every message box has. Where it exists, **Manual**, sometimes labeled **Manually approve**, is the choice for approving each change. Claude for iOS and Android keeps the setting behind the **+** button.

A tool marked **Needs approval** doesn't always produce a prompt. In **Auto** mode, Claude can use such a tool without asking unless an automated check flags the action as risky. That check can miss risky actions, and new conversations can start in **Auto**, so look at the mode before asking for a change. Selecting **Skip all approvals** in Cowork takes away the automated check as well.

When a prompt does appear, read the request first. **Allow once** approves that single change, and Claude asks again the next time. On Team and Enterprise plans, an Owner or Primary Owner can limit these choices.